**Q: Checking my reading of the workspace options for an Anthropic telemetry destination in Terraform: an exclude list with nothing in it means every workspace is covered?**

That's right, and the opposite holds for `include`: with no IDs, it covers no workspace. In the Anthropic Terraform provider, the `workspaces` attribute of `anthropic_telemetry_destination` has three optional nested forms, `all`, `include` and `exclude`. Both `include` and `exclude` take `workspace_ids`, a set of at most 100 workspace IDs in the form `wrkspc_...`. The order in which you list the IDs does not count.

```terraform
resource "anthropic_telemetry_destination" "example_telemetry_destination" {
  endpoint_url = "https://gateway.example.com"
  workspaces = {
    exclude = { workspace_ids = ["wrkspc_..."] }
  }
}
```

This destination covers the organization's workspaces except the one listed; `wrkspc_...` stands for a real ID.